Claude for Word lets users draft and revise academic writing without leaving Word. Anthropic says Claude works inside the document to help structure arguments, tighten methodology sections, and give feedback on grant proposals or manuscripts. Any changes it makes come in as tracked revisions, which the user accepts, rejects or adjusts.